`<project>-ws-<session-id>` and `workspace-<sandbox-name>` are the two name patterns for a session's `/workspace` volume on a self-hosted Claude Managed Agents server. The first applies on Docker Compose and includes the session's ID. The second applies on Kubernetes and is built from the name of the sandbox. These names identify which volume to mount read-only when copying a session's files.